Designing a Google Search Console (GSC) API or MCP (Model Context Protocol) connector, or troubleshooting one, raises questions of access. Those questions include the OAuth scopes involved, the permissions on each property, the isolation of grants, revocation, and the allowlists that name authorized read operations. The Claude marketplace plugin GSC (Search Console) Optimizer - Automations.app lists a skill that reviews all of these, called `gsc-api-access-and-revocation`.